**The approval page and what to say before it**

The approval page is where a customer authorizes your OAuth app for Linked billing, the Claude Platform OAuth beta feature that bills Claude API requests to their Claude organization. It displays the Claude account in use, so ask customers to check that account. Before sending real customers there, your product should also state that the approver needs the Admin or Billing role in their Claude organization, and show beside the button which account in your product is being linked.